For a live coding-interview coach, a missing reply hurts more than a slightly higher bill. Its developer retries refused Claude requests on a second model with a discount token, and has wrapped that call in an error handler that resends everything without the token.

Fallback credit, in beta on the Claude Messages API, has a mode for this. A failing token produces a 400 error by default. Passing `fallback_credit_token` as an object with `mode` set to `best_effort` makes the API serve the retry at the normal price when the token fails. In Python, where `token` came from the refusal's `stop_details.fallback_credit_token` and `messages` is the original conversation:

```python
response = client.beta.messages.create(
    model="claude-opus-4-8",
    max_tokens=1024,
    cache_control={"type": "ephemeral"},
    messages=messages,
    fallback_credit_token={"token": token, "mode": "best_effort"},
    betas=["fallback-credit-2026-07-01"],
)
```

The refused request needs the same beta.